`client.withOptions({ maxRetries: 10 }).beta.sessions` is the expression that gives a TypeScript custom tool loop for Claude Managed Agents (beta) its sessions client. The reference loop, which needs `@anthropic-ai/sdk` 1.19.0 or later, stores it in a `sessions` constant and makes four kinds of call through it, each with the session ID as the first argument: `events.send`, `events.stream`, `events.list` and `retrieve`.

```typescript
const sessions = client.withOptions({ maxRetries: 10 }).beta.sessions;

await sessions.events.send(session.id, { events: [event] }, { signal });
const stream = await sessions.events.stream(session.id);
const history = sessions.events.list(session.id); // iterate with for await
const current = await sessions.retrieve(session.id);
```